Pix, installments and Brazilian shipping by CEP are three of the ten topics handled by one Nuvemshop plugin in the Claude marketplace. Its other topics are mobile checkout, cart recovery, coupon profitability, popup opt-ins, product variants, Shopping feeds and GA4. These subjects are covered by the 10 skills of Nuvemshop Sales & CRO Skills - Automations.app.